# Porting reference: Managed Agents skill fields across SDK languages

Teams that move an agent definition from Python to another SDK need the matching field names. This reference covers skills in Claude Managed Agents (beta, header `managed-agents-2026-04-01`). A skill is a filesystem-based package of domain expertise. Listing it in the agent's array is one of two delivery routes, and the other is a GitHub repository mounted on the session. Agents on Amazon Bedrock use folders instead, with no Skills API or GitHub repository.

The Python starting point mixes one pre-built skill with one custom skill:

```python
agent = client.beta.agents.create(
    name="Financial Analyst",
    model="claude-opus-5-6",
    system="You are a financial analysis agent.",
    skills=[
        {"type": "anthropic", "skill_id": "xlsx"},
        {
            "type": "custom",
            "skill_id": "skill_01AbCdEfGhIjKlMnOpQrStUv",
            "version": "latest",
        },
    ],
)
```

| Python | Java | PHP | C# and Go |
| --- | --- | --- | --- |
| `skills` | `skills` | `skills` | `Skills` |
| `type` | `type` | `type` | `Type` |
| `skill_id` | `skillId` | `skillID` | `SkillID` |
| `version` | `version` | `version` | `Version` |
| `display_name` | `displayName` | `displayName` | `DisplayName` |

What each field means:

- `type` is `anthropic` for a pre-built skill and `custom` for one authored in your workspace.
- `skill_id` holds a short name such as `xlsx` for Anthropic skills. For custom skills it holds the `skill_*` ID that creation returned.
- `version` is optional for both types. It pins a specific version or takes `latest`, which is also the default, so the `xlsx` entry above resolves to `latest`.
- `display_name` belongs to the Skills API call that creates a custom skill. It is optional, allows up to 255 characters, and needn't be unique within the workspace. Without it, the `name` field in `SKILL.md` supplies the display name.